Statisticians at a labor department want Claude's tools to install packages and fetch pages from a public data site. In Claude for Government, their administrator adds those hostnames to **Allowed network hosts**, under **Sessions and access** on the **Config** page. It lists the hostnames that tools may reach, defaults to **None listed**, and applies to Claude Desktop and Claude Code.

The list covers:

- web fetch and shell commands in Chat and Cowork
- inline visualizations
- sandboxed shell commands of Code sessions on macOS and Linux
- shell commands of the Claude Code command-line tool while **Shell command sandbox** is **On**

Web search, connectors, and the app's own connections do not use the list, so leaving a host off it does not restrict those.